**Where to enforce an approval before a deploy, refund or payment**

A deploy, a refund, or a payment often has to wait for an approval or a passing check. That gate belongs in code that the developer writes and runs. Leaving it to how Claude interprets a tool result is unsafe, since text from outside can resemble a real result. This rule is the main protection in Claude Messages API applications that use async tools, the feature where a call is answered with `status: "running"` and finished by a later `tool_result` block.